# How wide is each model list for Claude adaptive thinking?

Adaptive thinking is Claude's way of deciding, separately for every request, whether to think and how long. The Messages API model lists for the feature come in different sizes, and several of them nest inside one another.

The Claude API has a list of 18 models. Remove Claude Mythos Preview and what remains is the list shared by Claude Models on Google Cloud (Google managed) and Microsoft Foundry (hosted on Anthropic). No other model differs, so a developer who moves from the Claude API to either platform needs to check only for a dependency on Claude Mythos Preview.

On the Google-managed platform, those 17 models break down as follows. Opus is the largest group with six versions: 5.6, 5.5, 5, 4.8, 4.7, and 4.6. Sonnet has four: 5.6, 5.5, 5, and 4.6. Fable and Mythos each have three, numbered 5.2, 5.1, and 5. Claude Haiku 5.5 completes the set.

Microsoft Foundry (hosted on Azure) is narrower. Its 7 models are Claude Opus 5.5, Claude Opus 5, Claude Opus 4.8, Claude Sonnet 5.6, Claude Sonnet 5.5, Claude Sonnet 5, and Claude Haiku 5.5. Every one of them also belongs to the 17 on Microsoft Foundry (hosted on Anthropic), so the Azure-hosted option adds no model of its own.

Data handling for adaptive thinking is stated separately from these lists:

| Item | Status |
| --- | --- |
| Zero data retention | Eligible (restrictions apply to Covered Models) |
| HIPAA | Eligible |

Both rows apply to one endpoint, `/v1/messages`. The Covered Models restriction is attached to the zero data retention status.